`tokio::spawn` and `spawn_blocking` split the slow work of a Claude Managed Agents (beta) event loop in the Rust SDK by kind. Slow tools and approvals go into `tokio::spawn`; when that code blocks, `spawn_blocking` takes it instead. Either way the work leaves the loop, which returns to `stream.try_next()` and goes on receiving session events.

```rust
// Blocking custom tool: run_custom_tool is your own function.
let id = call.id.clone();
let job = spawn_blocking(move || run_custom_tool(&call.name, &call.input));
```

The tool's output still has to reach the session afterwards, as a `UserEvent::user_custom_tool_result(id, output)` event.